To save time, a developer at a video-captioning service copied one environment file onto the server and onto the workers that the team runs itself for self-hosted Claude Managed Agents. The file includes the server API key. Some of those workers also isolate agent code with the `srt` sandboxing script.

Each choice could expose a secret, and an exposed secret stays valid until it is replaced. Both can be fixed before upgrading.

**Server API key in a worker's environment variable.** Agents can read it. Remove the key from the worker first. Then replace it by the same procedure used for the sample server API key, and replace your environment keys too.

**The `srt` script.** Sandbox code could read the environment key. Set up the script and its policy again from the documentation in the new release's archive, and only then replace the environment key.